**What am I looking at in the `cli_api_auto_mode_server_check` lines of a Claude Desktop diagnostic report? I also retried in the same session and got nothing new.**

These lines in `cli-diagnostics-log.txt` record the model provider's review of Auto mode actions on an LLM gateway deployment. The `data` of each line contains a `state` and a `switch`, and some lines add a `reason`. A `requested` line tells you that the session asked the provider for the review, and the lines that follow it give the outcome. Your retry showed nothing new because a session writes each kind of line just once, so every test needs a new session. The report also covers streamed responses only.